**New to async tools. I returned a result with `status: "running"` and the API says the request needs an entry for the wait tool. I do have something named `wait` in there. What am I missing?**

The 400 error `a request with a running or late result needs an entry for the wait tool` appears when `messages` contain a running result or a late result and `tools` has no entry for the wait tool. A custom tool that happens to be named `wait` doesn't count as the wait tool in the Claude Messages API.

Fix it in this order: rename your custom tool, rename its earlier calls in `messages`, then declare the wait tool in `tools`. On a message thread, a continue request can't send `tools`, so replay the conversation in a new create request that declares it.